**Where the restoring message goes**

During harvest, a vineyard's planning agent prunes its own tool list and accidentally withdraws the ability to pause for soil lab results that arrive late. The next Claude Messages API request fails with `must leave the wait tool available after its last message`.

A `tool_removal` block took away the wait tool, which async tools need while running or late results are in `messages`. To bring it back, append this `system` message at the end of `messages`, after the last `user` message:

```json
{
  "role": "system",
  "content": [
    {
      "type": "tool_addition",
      "tool": { "type": "tool_reference", "name": "wait" }
    }
  ]
}
```

The block holds a reference to a tool, with no definition. It names the wait tool's entry in `tools`, so that entry has to stay in the request. A `tool_addition` block can't define the wait tool by itself.